**Glossary: files you meet when storing a Claude app eval**

These terms come up at the end of `/claude-api build-eval`, the claude-api skill workflow that builds an eval (inputs, a runner and a grader) for a Claude-powered application. In the paths below, `<flow>` stands for the name of the flow being evaluated.

**Transcripts.** The records of what happened in each eval case, kept in `traces/` inside `.claude/hillclimb/<flow>/`. The recommended commit keeps them out of version control through the `.gitignore` pattern `**/traces/`. They go into the repository only when the transcripts are themselves evidence that the team wants stored there.

**Derived and bulk output.** The material that the recommended `.gitignore` blocks. Next to the transcript pattern it names three more entries: `report.html`, `state.json` and `trajectory/`.

**Lite report builder.** The script `shared/evals/report/build-report-lite.mjs`, which belongs to the claude-api skill. It weighs 15 KB and depends on nothing else.

**Self-contained eval.** A committed eval directory that carries its own copy of the lite report builder, so the report can be rebuilt from what the repository holds.

**Full viewer.** The larger report tool, made of `build-report.mjs` and its `lib/` directory, roughly 1 MB together. Bundling it into the committed eval directory is a possible choice only if those files are present on disk. When they are absent, the lite builder is the one to copy.